Doubling the number of steps in a travel-expense auditing agent raised its bill about fourfold, and the developer is debating whether to change models, lower effort or shorten the prompt.

The lever to turn on first on Claude Platform is prompt caching. By default, every turn of an agentic task resends the entire growing conversation: the system prompt, the tool definitions and every prior turn. A 40-turn task sends its first turn 40 times, so task cost grows with roughly the square of turn count.

Prompt caching leaves the resending in place but makes each resend cost a tenth as much or less, without touching quality. It was usually the largest lever in Anthropic's measurements, which are internal and directional. Changing models or effort trades away intelligence, so those choices come afterward.